**If I disable a model org-wide and a Slack channel is set to use it, does Claude stop working in that channel?**

Not right away. On the Enterprise plan, turning a model off for the whole organization on the **Models** page takes it out of Claude Tag's lists in Slack, and Claude declines requests to switch to it.

A channel, workspace, or organization whose **Model** setting names the disabled model keeps going, though. Claude starts sessions there on a fallback model that is still on, and the footer of the first reply tells you which model served it. Claude declines only once every fallback has been turned off as well.